**Support thread: two problems in a recipe assistant built on the Claude API**

> **Developer:** My app lets Claude call a pantry lookup tool. I return the stock list in a `tool_result` block and add "Suggest only vegetarian dishes" at the bottom. Claude asks the user to confirm that instruction instead of just following it. Also, some follow-up requests fail with a 400. Are these related?

They are separate problems. The confirmation request most likely comes from where your sentence sits: your own instruction is being delivered within the `tool_result` content, and Claude is trained to treat instructions there as possibly untrusted. Return only the stock list, and move the vegetarian rule elsewhere.

> **Developer:** Where should it go?

You have two options. Send it in a `user` turn after the `tool_result` block, or send it in a mid-conversation system message. The second option exists only on supported models, so check that yours is one of them. What does the 400 say?

> **Developer:** It is an `invalid_request_error` with `` `thinking` or `redacted_thinking` blocks in the latest assistant message cannot be modified ``. I rebuild Claude's message and trim its text before resending it.

That explains it. When this text appears as you continue after a tool call, your application has altered the thinking blocks in Claude's reply. Remove the rebuilding step. Resend the entire assistant message just as it arrived, and append your `tool_result` after it.